Suppose `X-Client` is set through `inferenceCustomHeaders` or a credential helper in Claude Desktop on 3P, and a usage tag (beta) uses that name too. Model requests that have the tag send the user's chosen value in place of the configured one, while untagged requests go out with the configured `X-Client` unchanged. This replacement comes from the tag's `header` field, which Claude Desktop honors from version 19.28495.1 and which should never name a credential-carrying header like `Authorization`.